Defined conditions limit when people at Anthropic may access content that a customer sent to Claude. The access has to be for incident response or for safety review, and it has to fall under a reason code that is published. Making this restricted access visible to the customer is the job of Access Transparency, which eligible organizations receive as audit events through the Compliance API.